**I assumed the Yardi Deal Manager plugin for Claude was only meant for brokers. Is it any use to an owner?**

The plugin is not limited to brokers. Its Claude marketplace listing names four audiences for the Yardi Deal Manager plugin: leasing teams, brokers, asset managers and property owners. Owners are therefore one of the groups it was built for. The listing describes these users as people "who need timely, reliable insights to make confident decisions." A property owner would use it the same way a broker or an asset manager would, by connecting Yardi Deal Manager data to Claude and asking questions about the commercial leasing pipeline.